`extra_headers` on `client.messages.create` in the Claude Python SDK adds the `anthropic-workspace-id` header to a single request. A Developer API key scoped to the organization needs that header on every Claude API request, while a key scoped to one workspace can omit the argument. To apply the header to all requests from a client, pass `default_headers` to `Anthropic()` when creating it.

```python
client = Anthropic()  # reads ANTHROPIC_API_KEY

message = client.messages.create(
    model="claude-opus-5-6",
    max_tokens=1024,
    messages=[{"role": "user", "content": "Summarize this week's tickets"}],
    extra_headers={"anthropic-workspace-id": "wrkspc_01AbCdEfGhJkLmNpQrStUvWx"},
)
print(message.content)
```